**New here! I added web search to my Claude API request. Where do I write the function that does the searching and hands the results back?**

You don't write one. Web search is a server tool, so the Claude API executes it internally. The response shows a `server_tool_use` block for the call, followed in that same assistant turn by a `web_search_tool_result` block, and the two are linked through `tool_use_id`. A client `tool_use` block expects a `tool_result` from you; a `server_tool_use` block does not.

One case looks different. When Claude calls one of your client tools at the same time, the `server_tool_use` block arrives with no result and the response ends with `stop_reason: "tool_use"`. The API runs the search once your next request returns the client `tool_result` blocks.